A Python developer maintains a recipe-planning agent for a meal-kit service. He has already retrieved the agent into a variable called `agent` and wants to switch it to `claude-opus-5-6`, then see what was actually stored.

The Python SDK call for Claude Managed Agents (beta) takes the retrieved agent's ID, its version, and a `model` object:

```python
updated_agent = client.beta.agents.update(
    agent.id,
    version=agent.version,
    model={
        "id": "claude-opus-5-6",
        "effort": "medium",
        "inference_geo": "us",
    },
)

print(updated_agent.model)
```

The printed `updated_agent.model` is the resulting model value. This example sets an effort level and pins where inference runs; he can change or remove both settings to match his choices. Sessions created afterward use the new model, unless something such as a version pin keeps them on the old agent version.